Participants who join a meeting with a Zoom client or a web join link need a URL intended for attendees rather than for the host. For meetings created through the Zoom REST API, that URL is `join_url`, as explained in the REST API skill of the partner-built Zoom plugin for Claude. The creation call typically returns it together with the host's `start_url` and the meeting number, `id`.